A transit-app developer uses Claude to turn timetable data into rider directions. Two things in the eval stand out: one case about a night bus has failed in all five rounds despite repeated prompt additions, and the newest prompt shows a large overall jump.

Both observations depend on the grader, the component that marks each answer right or wrong, and a faulty grader can distort results. In one measured case, re-grading shrank a claimed +9-point win to +3.

A case that fails every round is a reason to suspect the grader before grinding more prompt content at it. The developer should read the night-bus answer next to the grader's verdict and check whether the verdict is justified. If the grader turns out to be wrong, the runs are re-graded before the jump is believed. Prompt work on that case resumes only once the failure survives the audit.